An incident checklist for a drone-survey reporting agent ends with "delete leftover folders after a crash." The team has since added throwaway sandboxes that run one job each alongside its permanent office server, and nobody knows whether the step applies everywhere.

For self-hosted workers in Claude Managed Agents (beta), it depends on the host. A worker that is killed before its teardown runs leaves the memory store's directory behind under `/mnt/memory/`.

On the office server, which is long-lived, remove that leftover directory before the next session that attaches the same store. Otherwise the next worker logs `something already exists at the memory store's path`. A sandbox that serves one session and is then discarded needs no cleanup.

In both cases, memory edits that had not synced before the kill are lost, so the checklist should also recommend stopping workers with SIGTERM and allowing them time to finish.